The Lovable plugin for Claude Code, which connects to Lovable's AI-powered app builder, is organized around three main slash commands:

- `/lovable:build` creates a new app.
- `/lovable:iterate` sends change requests to a project that already exists.
- `/lovable:db` manages a project's Cloud Postgres database.

All three share the `/lovable:` prefix, and the word after the colon indicates the workflow.